**Launching a local MCP server binary from Go for Claude's tool runner: what does the setup look like?**

Use the MCP (Model Context Protocol) Go library, imported as `mcpsdk "github.com/modelcontextprotocol/go-sdk/mcp"`. Create a client that identifies your app, then connect it with a `CommandTransport` holding the server's command:

```go
mcpClient := mcpsdk.NewClient(&mcpsdk.Implementation{Name: "my-app", Version: "1.0.0"}, nil)
session, err := mcpClient.Connect(ctx, &mcpsdk.CommandTransport{Command: exec.Command("mcp-server")}, nil)
if err != nil { log.Fatal(err) }
defer session.Close()
```

The resulting `session` is what you list the server's tools from before handing them to the beta tool runner (`BetaToolRunner`) in the Claude API's Go SDK. Watch its lifetime: the session must stay open until the runner is done, so place the `defer session.Close()` in a function that doesn't return before the run finishes.